A tagged ID such as "claude_sync_source_01HX..." in the results of `GET /v1/compliance/activities` points to one of the organization's GitHub integrations. Matching on this value connects the Compliance API records of an integration being enabled (`claude_github_integration_created`), reconfigured (`claude_github_integration_updated`) and disabled (`claude_github_integration_deleted`). All three activity types store the ID as a string in the `integration_id` field.